**Annotated terminal session: getting an `org:admin` token for the Claude Admin API**

The session below uses the latest version of the `ant` CLI, which this procedure requires. Its goal is an access token with the `org:admin` scope, one of the credentials that the Admin API accepts for managing an organization.

The administrator opens a shell reserved for administration. An ordinary sign-in works in a single workspace, while an admin sign-in can make changes across the organization, and these commands alter environment variables.

```bash
unset ANTHROPIC_API_KEY
```

This line matters because the default SDK client reads an Admin API key from `ANTHROPIC_API_KEY` or an access token from `ANTHROPIC_AUTH_TOKEN`. As long as the key variable has a value, both the SDK and the CLI choose the key over the token.

```bash
ant auth login --profile admin --admin
```

The sign-in goes under its own profile, `admin`, which becomes the CLI's active profile for other shells too. The `--admin` flag puts `org:admin` on top of the scopes that a sign-in already requests. In this organization the command fails with `This organization doesn't allow signing in without an API key`, so the administrator swaps the flag:

```bash
ant auth login --profile admin --scope "org:admin"
export ANTHROPIC_AUTH_TOKEN=$(ant auth print-credentials \
  --profile admin --access-token)
```

A token obtained with `--scope "org:admin"` manages the organization but cannot call Claude. Where `--admin` succeeds, the same `export` line follows it.

The `unset` and the `export` touched this one shell and no other. Closing it reverses both. An administrator who wants to keep the shell open unsets `ANTHROPIC_AUTH_TOKEN` and, if they use `ANTHROPIC_API_KEY`, sets it again.